**Q: I keep seeing the router prompt in the single-agent-loop-kit support-desk example called a "Frankenprompt". What's wrong with it?**

The example's answer key, in anthropics/single-agent-loop-kit, uses that word because different teams added rules that contradict each other. The router is the part that picks which subagent handles a request. The orders team's rule says to call orders before shipping, while the shipping team's rule says to route delivery questions to shipping first. The returns team added a rule that sends a mixed request to returns even when the request also needs something else.

An audit is expected to notice this, along with a duplication in the tool code: three teams each wrap `get_order` in `app/tools.py`.